To make Claude Sonnet 5.5 respond without thinking first, do not reach for `"disabled"`, because this model rejects that value. Keep `output_config.effort` no higher than `high`, then send the type that Claude Sonnet 5.5 uses in its place. A request carrying this type to any other Claude model fails with a 400 error, so apply it only to Claude Sonnet 5.5 calls on the Claude API. The value is `between_tools`:

```json
"thinking": {"type": "between_tools"}
```